Seeing every prompt a user sends, changing a tool call, and allowing or denying that call before the permission prompt is shown are abilities that go beyond the ordinary parts of a Claude Code plugin. They belong to code that executes within Claude Code, and a plugin with such code is called a mod. An administrator deciding whether to leave mods on weighs this reach, since a mod has no sandbox and acts with its installing user's permissions.